Two engineers on a podcast-hosting service both want an agent to run on a timer. One writes a shell script with curl, the other uses the Python SDK, and they can't agree on whether a special header is needed, since the Python code never mentions one.

Both are using scheduled deployments in Claude Managed Agents, which run an agent on a cron schedule, and the feature does require the `managed-agents-2026-04-01` beta header. The Python code doesn't show it because the SDK sets it automatically for `client.beta.deployments.*` and `client.beta.deployment_runs.*` calls. Deployment runs are the records written for each trigger attempt.

The engineer using curl has no SDK to add the header, so his requests must include this line themselves:

```bash
-H "anthropic-beta: managed-agents-2026-04-01"
```